A developer running an agent on the Claude API may ask whether Claude's reasoning before a tool call is cached or only the tool's output. Both are cached, and they go together: the tool results are cached along with the thinking blocks that came before them in the loop. Thinking blocks are the parts of an assistant message that carry the reasoning, and the feature that caches them in this way is prompt caching.